**My timestamp parser choked on `2026-11-20T09:14:07.482913Z` from an Anthropic webhook. Malformed? Also, what moment does it record?**

The value is valid. In `external_key.*` events (customer-managed encryption keys) and `external_storage.*` events (customer-owned storage buckets), `created_at` can include fractional seconds, so the parser needs to accept them.

It records when Anthropic first tried to send the event. It isn't the time the key failed or recovered, and it isn't the time the daily bucket check ran. The gap can be sizable: `external_key.failed` usually arrives within 30 minutes of a key being disabled, and that assumes about one Messages API request a minute in each workspace that uses the key.

These events belong to organization webhooks, which are in beta on the Claude API.